An engineer maintains a spreadsheet-analysis agent that uses thinking and returns Claude's thinking blocks (the reasoning content from earlier assistant turns) with each follow-up. To tidy things up, her code rewords the system prompt and trims an old user message mid-session. She expected to lose some cache savings, but a request fails with a 400 error.

On Claude models with preserved thinking, such edits carry a larger risk than a prompt cache miss. After a change to the tools, the system prompt, or any earlier message, a Claude API request that passes thinking blocks back can be rejected with a 400.

She can avoid these edits by leaving that earlier content as it was sent. If her model supports mid-conversation system messages, new instructions go in the text of an appended `{"role": "system"}` message, which also keeps the cached prefix matching. Claude Sonnet 5 lacks that message type.